`claude plugin configure`, run without flags in Claude Code v2.1.285 or later, lists each of a plugin's options with up to three labels in order. The first is `required` or `optional`, the second is `sensitive` when the manifest declares the option sensitive, and the last is `set` or `not set`. No saved values appear in this listing. Adding `--json` includes the saved values of non-sensitive options, while the text of a sensitive option is never output.